**Four quiet steps, then an update: what happens to the count?**

Suppose a Claude agent makes four tool-calling steps in silence and prints a progress update on the fifth. In Anthropic's beta Python reminder loop, no reminder goes out, because `if spoke: quiet_steps = reminders = 0` wipes both counters. Had the fifth step been silent too, `quiet_steps += 1` would reach five, the loop would append a turn-scoped system reminder, set `quiet_steps = 0` and run `reminders += 1`. After three unanswered reminders it sends no more until Claude speaks. The test is `quiet_steps >= QUIET_LIMIT and reminders < MAX_REMINDERS`, with `QUIET_LIMIT = 5` and `MAX_REMINDERS = 3`.